**Is it enough to send the customer's profile ID on the first message of a chat and skip it on follow-ups?**

No. Send it on every turn. For a `passthrough` user profile, the access type for a company that buys API access from you, a switch between its `uprof_` ID and any other ID, or no ID, has consequences. The Claude API can drop the conversation's earlier thinking blocks, as it does with blocks from another account, and Claude then answers without that reasoning. Adding, removing, and swapping the ID all count.

In the Python SDK, pass the same value on each call:

```python
message = client.messages.create(
    model="claude-opus-5-6",
    max_tokens=1024,
    messages=conversation,
    user_profile_id=profile_id,
)
```

Here `conversation` is the message history and `profile_id` comes from your own customer record.